**In review** and **Not reviewed** are two marks from skill and plugin security scanning on the Claude Enterprise plan. **In review** means the skill is still being scanned and can't be used yet; scans usually take 1–2 minutes. **Not reviewed** means the scan couldn't finish. In that case a banner says the scan didn't complete, and the skill can't be used.